An operations engineer is building a Zoom chat bot for equipment requests. Staff will type a command to start, click a button to pick a category and fill in a form with the details, and he needs to tell these three actions apart on his server. The Zoom plugin, a partner-built Claude plugin, lists a separate Zoom Team Chat webhook event for each in its webhook guide. A webhook is the POST request Zoom sends to the bot's server when something happens. `bot_notification` fires when a user messages the bot or uses a slash command. `interactive_message_actions` fires when a user clicks a button. `chat_message.submit` fires when a user submits a form. The event name arrives in the `event` field of the request body, so his code can branch on it.